**Our admin controls plugins and the Marketing one hasn't shown up for me. Am I stuck until it does? What does it even do?**

You aren't stuck. The ad performance recap prompt for Claude Cowork works without the Marketing plugin, so if your admin manages plugins and it isn't available yet, skip that step and paste the prompt:

```
Analyze this campaign's ad performance and build the recap deck: what worked, what didn't, and what we change next time. Post a digest to the team Slack with the top three movers, and create a shared artifact I can refresh from the underlying data.
```

Once you have it, the plugin helps you create content, plan campaigns, analyze performance across marketing channels, keep brand voice consistent, track competitors, and report on what's working.